**Q: I'm building an MCP App that shows a task board inside Claude. Which clicks should my UI deal with itself instead of sending the user back to the conversation?**

Keep direct actions on content your app already controls inside the app. An MCP App is an interactive interface that appears within Claude's conversation, and five kinds of interaction belong in its own UI:

- Direct manipulation, such as sliders, toggles, and selections
- Filtering or sorting data that's already on display
- Expanding and collapsing content sections
- Confirming or executing a prepared action, such as "Mark complete," "Send," or "Save"
- Interacting with visualizations, such as hover states or clicking data points

On your board, sorting the visible tasks, collapsing a group, and pressing "Mark complete" all stay in the app.